Before writing a Messages API request that skips Claude's reasoning, a developer can check the `model` value against this list: `claude-haiku-4-5-20251001`, `claude-haiku-5-5`, `claude-sonnet-4-6`, `claude-sonnet-5`, `claude-sonnet-5-5`, `claude-opus-4-5-20251101`, `claude-opus-4-6`, `claude-opus-4-7`, `claude-opus-4-8` or `claude-opus-5`. An effort of `high` or lower is also required on `claude-haiku-5-5`, `claude-sonnet-5-5` and `claude-opus-5`. These are the IDs of the models that support turning off thinking.